**Q: I'm scripting our Claude API federation setup. Can I create the rule first and add the issuer and service account afterwards?**

No, reverse that order. When you call the beta endpoint `POST /v1/organizations/federation_rules`, both the federation issuer named by `issuer_id` and the service account named in `target` must already exist, and they must belong to the same organization as the rule. A request that points to an invalid issuer or service account is rejected with a 400 error. The workspace reference you supply is validated as well. In your script, make sure the issuer and the service account are in place, collect their tagged IDs (such as `fdis_01SDCCSbTxrXDpWc1phhtcfK` and `svac_01SDCCSbTxrXDpWc1phhtcfK`), and only then create the rule.